**Q: Our firm is both an SEC-registered adviser and a broker-dealer. My understanding is that we answer to the adviser rules and the brokerage rules together. Does the Claude for Financial Advisors checklist agree?**

Yes. The SEC compliance checklist in Anthropic's Claude for Financial Advisors plugin, a snapshot of the rules as of July 2026, calls such a firm a dual registrant (RIA plus broker-dealer, where RIA means registered investment adviser). An SEC-registered RIA alone is governed by Section 206 and by Rule 206(4)-1, known as the Marketing Rule, which binds advisers registered or required to be registered with the SEC. A dual registrant carries both of those and is also governed by FINRA 2210 and Reg BI.